**Reference: Tool Names in the RainFocus Connector for Claude**

The RainFocus connector gives Claude access to the data of events run on the RainFocus event platform. Its Claude marketplace listing names 24 tools: 21 begin with `get_` and three begin with `post_`. The names fall into four groups by pattern, and the spelling and capitalization below match the listing exactly.

**Nine tools end in `_load`:**

```
get_account_load
get_attendee_load
get_attribute_load
get_attributevalue_load
get_booth_load
get_exhibitor_load
get_meeting_load
get_room_load
get_session_load
```

**Seven tools have `DataDump` in the name.** Three of them share the `get_entityDataDump_` prefix and end with attendee, exhibitor, or session. The other four cover booth, schedule, interest, and exhibitor interest in their names.

```
get_entityDataDump_attendee
get_entityDataDump_exhibitor
get_entityDataDump_session
get_boothDataDump
get_scheduleDataDump
get_interestDataDump
get_exhibitorInterestDataDump
```

**Five `get_` tools fit neither pattern:**

```
get_attribute_search
get_meetingProgram
get_rooms
get_sessionAttendance
get_session_attendance
```

**Three tools begin with `post_`,** and each of them ends in `_store`:

```
post_room_store
post_sessionTime_store
post_session_store
```

Several names are easy to confuse. `get_sessionAttendance` and `get_session_attendance` appear as two separate entries, one in camel case and one with underscores. `get_room_load` and `get_rooms` are likewise separate. Three names start with `get_attribute`: `get_attribute_load`, `get_attribute_search`, and `get_attributevalue_load`, the last of which writes "attributevalue" as a single lowercase word. The nine, seven, and five tools in the first three groups add up to the 21 `get_` tools.